The pricing lookup service at a wine distributor was hardened last quarter to refuse hostnames it doesn't recognize. Now that Claude is calling it, every attempt comes back refused with status 421.

Claude reaches this Model Context Protocol (MCP) server through an MCP tunnel in Claude Enterprise. The tunnel's proxy forwards each request along a route, which maps a name to the server's internal URL, and the `Host` header holds that URL's host and port. A `request completed` log line with status 421 means the server refused that header.

The developer reads the internal URL from the route and adds its host and port together to the server's allowed hosts. For a server named `docs-mcp.example.corp` listening on port 8080, the entry is `docs-mcp.example.corp:8080`. The change belongs on the server, since the proxy returns its response unchanged. On a research preview tunnel, this applies from release 3.0.0.